Claude Meetings, introduced in beta by Anthropic on November 12, 2026, makes Claude's presence on a video call visible. When Claude joins, it appears as a participant and posts a notice in the call's chat. It saves a transcript, a summary and screen descriptions. It does not save audio.